**Q: We hold both utility and design patents in the US. I believe only the utility ones carry maintenance fees. Does the ip-legal portfolio skill treat it that way?**

It does. According to the portfolio skill in the ip-legal plugin of claude-for-legal, US utility patent maintenance fees fall due 3.5, 7.5 and 11.5 years from grant. There is a 6-month grace window with a surcharge, and after that, revival by petition may be possible if the lapse was unintentional.

US design patents have no maintenance fees and need no action mid-term. Their term is 15 years from grant for applications filed on or after May 13, 2015, and 14 years for applications filed earlier. The skill says to confirm computed deadlines against USPTO Patent Center before acting.